Henrik looks after a members-only forum for model railway hobbyists. Posts sit behind a login, and the sign-up form has one of those puzzles that check whether a visitor is human. A member asks him whether Anthropic gets past such barriers when gathering material to train Claude.

Anthropic's stated policies address both barriers. As part of minimizing the privacy impact of training, Anthropic operates under strict policies and guidelines, including that it does not access password-protected pages and does not bypass CAPTCHA controls, the human-check puzzles on Henrik's form. Anthropic also obtains datasets under commercial agreements with third-party businesses, and it undertakes due diligence on the data that it licenses. Henrik can pass along those three points: no entry to password-protected pages, no CAPTCHA bypassing, and due diligence on licensed data.